# Questions and answers for authors of interactive slash commands

**Where is guidance on Claude Code commands that ask the user questions?**
The anthropics/claude-plugins-official repository holds the plugin-dev plugin, whose command-development skill includes a reference file named interactive-commands.md. It explains how to create slash commands that gather user feedback and make decisions by way of AskUserQuestion, a tool that presents questions with described options during command execution.

**Should every input become a question?**
No. The skill prefers command arguments, the values passed when a command is invoked, in four situations. Simple values such as names, numbers and file paths belong in arguments, and so do inputs the user already has. Arguments also suit workflows that ought to be scriptable and automatable, and quick invocations that a prompt would delay.

**How much can one call ask?**
A single AskUserQuestion call carries at least 1 and at most 4 questions. For each question the skill says to offer 2 to 4 options, and not more.

**How can a command let the user review choices before it acts?**
The skill's multi-stage workflow template has a confirmation stage for this purpose. The command first shows a summary of everything selected. It then asks "Does this configuration look correct?" under the header "Confirm", with three options: Yes, which proceeds with setup, No, which starts over, and Modify, described as "Let me adjust specific settings".

**What follows a Modify answer?**
The command asks the user which specific setting to change.